**Worked example: sorting GitHub owners and entries for a Claude Tag Bundle**

An administrator at a Claude Enterprise organization is preparing repository entries for a Bundle, using the beta Claude Tag API. She first works out which GitHub owners count as connected GitHub organizations.

*`acme`, an organization on github.com.* Two conditions apply on github.com: Claude's GitHub App must be installed, and the organization must be connected in claude.ai. `acme` meets both, so it counts.

*`acme-labs`, also on github.com.* Claude's GitHub App is installed, but nobody connected the organization in claude.ai. It doesn't count yet.

*`platform`, an organization on `git.example.com`.* This GitHub Enterprise host is set up in claude.ai, and `platform` has that host's GitHub App installed. It counts.

*An engineer's personal account.* Personal accounts don't count.

*`acme-old`, whose installation is suspended.* A suspended installation doesn't count.

That leaves `acme` and `platform`. On either kind of host, the GitHub App reaches the repositories that its installation covers. She then assigns entries to the write access list, `repositories`, and the read-only list, `read_only_repositories`:

```json
{
  "repositories": ["acme/api", "git.example.com/platform/*"],
  "read_only_repositories": ["acme/docs"]
}
```

The `acme` entries use the `owner/repo` form, which names one github.com repository and fits either list. They carry no host prefix, since `host` is reserved for GitHub Enterprise hosts and is never `github.com`.

The entry `git.example.com/platform/*` uses the `host/owner/*` form, which only the write access list accepts. It behaves like `owner/*` on that host: it names every repository the GitHub App reaches in `platform`. If the installation later reaches another repository in that organization, the entry covers it too.